**Comparison: the two commentary blocks in a session-report page**

The session-report skill from Anthropic's `claude-plugins-official` repository generates an HTML report of Claude Code usage from a template and an analyzer's JSON data. Two comment markers in the template show where Claude writes its own text, and the skill sets different rules for each.

| | Anomalies block | Optimizations block |
|---|---|---|
| Marker | `<!-- AGENT: anomalies -->` | `<!-- AGENT: optimizations -->` |
| Content | One-line findings | Suggestions tied to specific rows |
| Number of items | 3–5 | 1–4 |
| Element | A `take` div, such as `<div class="take bad">` | `<div class="callout">` |

Findings have the more detailed format. Inside the outer div, a `.fig` div carries one short number, which can be a percentage, a count or a multiplier like `12×`. A `.txt` div follows with one plain-English sentence naming the project, skill or prompt, its subject in `<b>` tags:

```html
<div class="take bad"><div class="fig">41.2%</div><div class="txt"><b>cc-monitor</b> consumed 41% of the week across just 3 sessions</div></div>
```

Wherever possible, a finding's figures are stated as a percentage of total tokens. The denominator is `overall.input_tokens.total + overall.output_tokens`, both read from the JSON.

The optimizations block sits at the bottom of the page. Its callouts recommend a change and connect it to particular rows of the data. The skill's sample reads: "`/weekly-status` spawned 7 subagents for 8.1% of total — scope it to fewer parallel agents".

One restriction applies while Claude edits the page, whichever block it is filling: existing sections are not to be restructured.